An office manager at an architecture firm uploaded instructions for setting up new client jobs. The upload worked, yet colleagues ask Claude for exactly this task and the instructions never come into play.

Anthropic's "The Complete Guide to Building Skills for Claude" calls this symptom "Skill never loads automatically," and its fix is to revise the description field. That field is the `description` line in the frontmatter, the YAML block of the skill's SKILL.md file. The guide offers a quick checklist of three questions:

- Is the description too generic? "Helps with projects" won't work.
- Does it include trigger phrases that users would actually say?
- Does it mention relevant file types, if applicable?

The manager replaces her vague one-liner with the wording that colleagues really use when they ask for a new job setup, and she names the file types involved.